Skipping the organization choice on the approval page doesn't mean that anyone at all can sign in. With the beta feature signing in with Claude, the person isn't asked to select an organization as long as the request holds only sign-in scopes and has no `connection_type`. Requests of every other kind, such as those for Linked billing, do need one of the person's Claude organizations. A developer who wants only members of their own organization to sign in can still get that restriction from the app setting called **Who can link**.